Concrete pours hinge on temperature, and a construction scheduler explains its weather function to Claude in a long paragraph kept far from the Java class that implements it. The paragraph and the class have drifted apart twice.

The Anthropic Java SDK can derive a tool from the class and add descriptions to its JSON schema through two Jackson annotations. `@JsonClassDescription` describes the tool, and `@JsonPropertyDescription` describes one parameter:

```java
import com.fasterxml.jackson.annotation.JsonClassDescription;
import com.fasterxml.jackson.annotation.JsonPropertyDescription;

enum Unit { CELSIUS, FAHRENHEIT }

@JsonClassDescription("Get the weather in a given location")
static class GetWeather {

    @JsonPropertyDescription("The city and state, e.g. San Francisco, CA")
    public String location;

    @JsonPropertyDescription("The unit of temperature")
    public Unit unit;
}
```

The fields define the parameters, and `unit` has an enum type with two values. The class must be top-level or `static` nested for Jackson to instantiate it. Calling `addTool(GetWeather.class)` on the beta `MessageCreateParams` builder registers it.